**`organization_installation_preference_inherited`**

`organization_installation_preference_inherited` is `true` on a plugin in the Claude Enterprise Plugins API while the plugin's organization-wide installation value comes from its marketplace's default. The value itself is reported in `organization_installation_preference` and is resolved in order: the plugin's own organization-wide setting, then the default of its marketplace (the container the plugin lives in), then `not_available`. Giving the plugin its own organization-wide setting ends the inheritance. Removing that setting returns the plugin to the marketplace default.